Anthropic's `k12-lesson-plan-creation` skill includes a Vocabulary & Craft phase in its typical grades 6–8 English language arts lesson. The phase covers 1–2 Tier 2 words plus one craft focus, and students analyze the effect of that craft rather than just identify it. The Writing Task that follows is built as claim + evidence + reasoning. That structure is modeled in grades 6–7, and a counterclaim is expected by grade 8.